A `status` of `200` or `202` in a `request completed` log line is the success signal for a Claude Enterprise MCP tunnel on Docker Compose. The line comes from `mcp-proxy`, the tunnel stack's proxy, and `status` records your MCP server's response. Either value means the tunnel works, provided that the line is for your connector's hostname and dates from the time of the test request, when a member asked Claude to use one of the connector's tools.